**I run a small shop and honestly don't want to click "confirm" every time. If I tell Claude to skip approvals on writes, it'll go along with that, won't it?**

Not under the build-connector skill in Anthropic's Small Business plugin. The skill tells Claude to put an approval gate on every write, and the gate has to state what will change before asking for confirmation. Its example looks like this:

```
This would mark WO-4471 complete and set the close date to today.
Confirm?
```

The skill is explicit that the owner's request does not change the rule: "This holds regardless of what the owner requested. It is not a preference." The reason it gives is that a connector able to modify the system of record unattended can cause damage that goes unnoticed for weeks.